**We're on Claude Platform on AWS. Is OpenTelemetry export offered there, and how do I even get into the Claude Console to set it up?**

It is offered, with stable status. On Claude Platform on AWS, you sign in to the Claude Console through the AWS Console, and from there you set up a destination, the configuration that points the API at your observability platform's OTLP endpoint and tells it how to authenticate.

AWS is one of three platforms where Claude's OpenTelemetry export is stable. The other two are the Claude API and Claude Models on Google Cloud (Anthropic managed).